**Q: I've looked all over the App Credentials page in Zoom Marketplace for a role value for my Meeting SDK app. It should be listed there with the key and secret, shouldn't it?**

That isn't where it comes from. According to the Meeting SDK environment-variables reference in the Zoom plugin for Claude, in Anthropic's knowledge-work-plugins repository, `ZOOM_ROLE` is set by your own app logic. App Credentials is the location given for `ZOOM_SDK_KEY` and `ZOOM_SDK_SECRET`.

`ZOOM_ROLE` sets the signature role, with `0` for attendee and `1` for host. For an attendee, the `.env` entry is:

```
ZOOM_ROLE=0
```

For a host, it is:

```
ZOOM_ROLE=1
```

The reference marks the variable as conditional rather than always required.